An agent loop that executes a tool as soon as arguments appear in a Claude Messages API stream acts too early. Arguments don't always trickle in, since a strict tool call might deliver its entire input when the call ends. The closing `content_block_stop` event may also be missing, leaving the `tool_use` block open with no further block after it. The check to make before executing anything is on the stop reason, which must be `tool_use`.